**Q: We run the Claude apps gateway on Kubernetes, and I'm tired of managing a static Anthropic key. Is there a keyless option?**

Use Workload Identity Federation on your `provider: anthropic` upstream, which replaces a static key or bearer. Setup has two parts. First, create a federation rule. Second, mount your workload's OIDC JWT as a file. On Kubernetes that can be a projected service-account token, and a CI platform's id-token works too.

The gateway exchanges the JWT for a short-lived bearer and refreshes it automatically. In `gateway.yaml`, the upstream's `auth` block names the mounted file in `identity_token_file`, alongside `federation_rule_id` and `organization_id`. A new token in that file takes effect without restarting the gateway.